After a model upgrade, the editor of a travel newsletter notices that the drafted articles sound different. They take positions on which neighborhoods are worth a visit, seldom open with affirming phrases, and use few emoji. The style prompt has not changed since it was written for an earlier model.

Prose style on long-form writing can shift with any new model. Claude Opus 4.8 leans toward a direct, opinionated style. It uses emoji sparingly and keeps validation-forward phrasing (wording that leads by affirming the reader) to a minimum. A product that depends on a specific voice should re-evaluate its style prompts against this new baseline. For the newsletter, the developer can generate a few articles with Claude Opus 4.8, compare them with the house voice, and revise the style prompt where the two differ.